A photo library organizer runs a local Model Context Protocol (MCP) server with tools for tagging and moving pictures. Its developer wrote a loop that copies each tool's definition, catches Claude's tool calls and forwards them by hand.

The Anthropic SDK's MCP tool helper converts MCP tools into Claude API tools for the tool runner, which executes tools automatically. In Python:

```python
tools_result = await mcp_client.list_tools()
runner = client.beta.messages.tool_runner(
    model="claude-opus-5-6",
    max_tokens=1024,
    messages=[{"role": "user", "content": "Tag my beach photos."}],
    tools=[async_mcp_tool(tool, mcp_client) for tool in tools_result.tools],
)
final_message = await runner.until_done()
```

The other SDKs pair up as follows:

- TypeScript: `mcpTools(tools, mcpClient)` with `client.beta.messages.toolRunner()`
- C#: `BetaMcp.ListToolsAsync(mcpClient)` with `client.Beta.Messages.ToolRunner()`
- Go: `mcp.NewBetaTools(tools, session)` with `client.Beta.Messages.NewToolRunner()`
- Java: `BetaMcp.mcpTools(tools, mcpClient)` with `client.beta().messages().toolRunner()`
- PHP: `BetaMcp::tools($tools, $mcp)` with `$client->beta->messages->toolRunner()`
- Ruby: `Anthropic::Mcp.tools(tools, mcp_client)`